**It's only a local experiment with Claude Managed Agents in Ruby. Surely hardcoding my API key in the script is fine for that?**

Local development is exactly where the no-argument constructor is preferred, so skip the hardcoded key. `Anthropic::Client.new` on its own resolves credentials from `ANTHROPIC_API_KEY`, `ANTHROPIC_AUTH_TOKEN` or an `ant auth login` profile. The `api_key:` argument is reserved for situations in which you must inject one specific key.

```ruby
require "anthropic"

# Preferred for local development
client = Anthropic::Client.new

# Only when a specific key must be injected
client = Anthropic::Client.new(api_key: "your-api-key")
```

If you go with the `ant auth login` profile, be aware that the Ruby client never renews that sign-in, through at least version 2.22.0 of the `anthropic` gem.